Changes to how an organization exports Cowork monitoring data over OpenTelemetry are tracked in the Claude Compliance API activity feed (`GET /v1/compliance/activities`). The endpoint, protocol, resource attributes and content capture each get an optional `previous_otlp_*` field for the state before the update and an optional `new_otlp_*` field for the state after it, while the optional `otlp_headers_change` reports on the export headers. The activity carrying these fields is `OrgCoworkOtlpSettingsUpdated`, with the type `org_cowork_otlp_settings_updated`.